"Will there be enough cash on payday?" is a question Claude can answer with a 30-day forecast. The inputs are incoming settlements, bills due, open invoices and the bank balance, and the resulting chart shows where cash dips lowest and when payroll falls. What happens next is up to the owner, who looks over the numbers and decides between chasing what's overdue and skipping ahead to the next payroll. The Claude for Small Business plugin provides this through its /plan-payroll skill.